**Which startup tasks can AI handle in 2026, per Anthropic?**

Five kinds of work appear in Anthropic's guide "The Founder's Playbook: Building an AI-Native Startup." According to the Playbook, AI in 2026 can write production code, conduct market research, synthesize competitive landscapes, draft investor materials, and automate operational workflows. Only the first of these is programming. The other four cover studying a market, pulling together a picture of the competition, preparing documents for investors, and running operations. The list is Anthropic's own description of what AI can do for startups as of 2026, and it appears in the chapter titled "The startup lifecycle, rebooted for 2026."